**Q: Which skill owns the floor layout in the claude-for-manufacturing plugin, and who reads it?**

One skill does both jobs. In Anthropic's claude-for-manufacturing plugin, a contract is a file defining the shape one skill emits and another consumes, and `floor-layout.md` (contract version 2) defines the stored floor layout. The `daily-production-report` skill emits the layout at step 9a, but only in an attended setup turn. On every later run, the same skill consumes it at step 9a to draw the floor view. The contract belongs to chain 3, one of the plugin's numbered skill chains, where the morning report inside the pulse reads the same profile.